A developer building a live progress panel notices that the first lines of an agent's activity are sometimes missing. His code submits the task and only afterwards starts listening for updates.

The fix in Claude Managed Agents is to reverse that order. A session's event stream is a server-sent event (SSE) connection, and sending before it is open risks losing events that fire in the race window between the two calls. In the Anthropic Python SDK, the `with` block opens the connection, and anything sent inside the block is guaranteed to be observable:

```python
with client.beta.sessions.events.stream(session.id) as stream:
    client.beta.sessions.events.send(
        session_id=session.id,
        events=[
            {
                "type": "user.message",
                "content": [{"type": "text", "text": "Fix the failing tests."}],
            }
        ],
    )
    for ev in stream:
        print(ev.type)
        if ev.type == "session.status_terminated":
            break
        if ev.type == "session.status_idle" and ev.stop_reason and ev.stop_reason.type == "end_turn":
            break
```

He moves the `send` call under the `with` line and reads `stream` afterwards.